**Q: For Seedance 2.0 R2V, what belongs in the prompt text versus the reference images?**

The QuickDesign skill draws the line this way for Seedance 2.0 Reference-to-Video. The first reference image, labeled `@Image1`, carries identity (face, hair, body type), wardrobe and accessories, lighting or mood, and the setting, which gets only a "same setting" pin in words. Product details such as stitching, labels or engravings come from further images, `@Image2` and `@Image3`, and are never described in prose. Words carry the action (gesture, gaze, posture change), written new for each segment, and the dialogue or voiceover, written as quoted speech. A change of camera framing, wider or closer, can go either in words or in a reference edited for that segment.